A quality engineer once waved through a quote that looked complete and later found it never said who owned the tooling. She wants incomplete quotes caught every time, including the omissions that nobody notices at a glance.

In the Claude for Manufacturing plugin, the supplier-quote-request skill marks a bid `off_format` when any mandated field is missing or comes in another shape. Every field not supplied is listed by name in `fields_missing`. Claude is told to build that list by checking each mandated field in turn, "not by noticing what stands out":

- unit price at each quantity break
- currency
- lead time, first article and production, from a named event
- tooling price, or a statement that none is needed
- tooling ownership
- MOQ (minimum order quantity)
- validity
- quality clause acceptance